# Organization users and workspace members

The Anthropic Python SDK addresses a person at two levels. An *organization user* is handled at the organization level and has the type `OrganizationUser`. A *workspace member* is handled within one workspace and has the type `WorkspaceMember`. Calls about a single person take a `user_id` at both levels.

At the organization level, `client.organization.users.list(**params)` fetches GET /v1/organizations/users as a `SyncPage[OrganizationUser]`. One user lives at /v1/organizations/users/{user_id}, where `retrieve(user_id)` reads the record with GET and `update(user_id, **params)` changes it with POST, both returning an `OrganizationUser`. A DELETE on the same path is exposed as `remove(user_id)` and returns a `UserRemoveResponse`. Those four methods are the whole resource, which includes neither `create` nor `delete`.

At the workspace level, `client.organization.workspaces.members` has five methods. Two work on the collection at /v1/organizations/workspaces/{workspace_id}/members: `add(workspace_id, **params)` posts a new member and returns a `WorkspaceMember`, and `list(workspace_id, **params)` gets a `SyncPage[WorkspaceMember]`. The other three work on /v1/organizations/workspaces/{workspace_id}/members/{user_id}. `retrieve` (GET) and `update` (POST) return a `WorkspaceMember`, and `remove` (DELETE) returns a `MemberRemoveResponse`. For these three, `workspace_id` can only be given as a keyword.

The two removal calls show the difference in scope:

```python
# Remove a member from one workspace -> MemberRemoveResponse
client.organization.workspaces.members.remove(user_id, workspace_id=workspace_id)

# Remove an organization user -> UserRemoveResponse
client.organization.users.remove(user_id)
```